To test a not-yet-final Claude feature, the developer of a podcast show-notes generator was about to drop her Python client and hand-write the JSON for Amazon Bedrock. The Anthropic Python SDK can already do it. On an `AnthropicBedrock` client, `client.beta.messages.create` accepts a `betas` list and puts it in the request body, which is where InvokeModel on `bedrock-runtime` looks for betas. The beta's own parameter goes in the same call:

```python
from anthropic import AnthropicBedrock

client = AnthropicBedrock(aws_region="us-west-2")

response = client.beta.messages.create(
    model="global.anthropic.claude-opus-4-6-v1",
    max_tokens=16000,
    betas=["compact-2026-09-04"],
    messages=[
        {"role": "user", "content": "List the episode's guests."},
        {"role": "assistant", "content": "Ana and Raj."},
        {"role": "user", "content": "Now draft an intro."},
    ],
    compaction={"type": "summarize"},
)
```

For another beta, she swaps the name and the `compaction` parameter. Models numbered 4.6 or lower, including Claude Opus 4.6, need the last major SDK version before API version `2026-10-21`: `pip install -U "anthropic[bedrock]<2"`.